**My understanding is that the long-horizon coding agent demo doesn't build its own network and just uses the default VPC. Correct? And can anything else reach the file system?**

You're correct about the VPC. The CDK stack in Anthropic's archived riv2025-long-horizon-coding-agent-demo repository uses the default VPC, which its infrastructure README calls the "simplest setup". EFS, the persistent file system, has its mount targets in private subnets, and a security group restricts EFS access to ECS tasks only, so the design keeps everything else out. The ECS tasks, which run the agent's container, can access the internet, and the stated reason is to reach the Anthropic API.